**Inspecting status codes, headers and bodies for an HTTP MCP server**

For an MCP server reached over SSE or Streamable HTTP, the MCP Inspector web client can show what crossed the wire below JSON-RPC: the status code, the headers in both directions, and the bodies. Entries are categorized as `auth`, `transport` or `discovery`, with Server Card and AI Catalog requests listed under `discovery`. When the connection is modern-era rather than legacy, sentinel values are decoded and the standardized `Mcp-*` headers are highlighted. The place to look is the Network tab.